`sub`, `oid` and `tid` do not change value between v1.0 and v2.0 Microsoft Entra tokens. Any part of an Anthropic federation rule that matches on them works with either version when an Azure workload uses Workload Identity Federation for the Claude API. This `claims` map, with the full object ID filled in, needs no version-specific edit:

```json
"claims": {
  "oid": "9f8e7d6c-1a2b-3c4d-5e6f-...",
  "tid": "<TENANT_ID>"
}
```

The issuer URL, the audience and the client ID claim do differ between versions.